An address without an active synced user gives provisioning rules nothing to match. Claude for Government began warning about that case in release 2026.12.11.1. The warning was placed in the tenant portal, on the **Identity and access** page, as part of **Preview routing**.